An engineer at a video-captioning company reaches Claude through Claude Platform on AWS. A friend at another firm described covering a whole product with just one approved profile, and the engineer is about to copy those steps.

The friend used the whole-application path of Enterprise Frontier Safeguards (EFS), where a single user profile covers an application whose builder answers No to the question about end users and holds the key and bucket. That path is written for Claude Platform. Claude Platform on AWS counts as a cloud platform here, despite the similar name. On any cloud platform, the instruction is to ask your account team before creating any user profiles. The captioning engineer's first move is therefore a message to the account team, and no profile gets created until that conversation has happened.